**A few low scores in my Claude app's eval look like answers that got cut off, and one or two look like the model declined. Can the eval track that apart from quality?**

Yes. An eval runner for a Claude app can log side-channel metrics, which are per-case measurements recorded alongside the output-quality grade rather than folded into it. Two of them match what you're seeing: whether the model refused, and whether it hit `max_tokens`.

With both recorded on every case, you can look at a poor grade and see whether that response was a refusal or ran into the token limit. If you build the eval with `/claude-api build-eval`, both appear in the menu of metrics that you are offered, and the ones you pick become columns in the report's full viewer.